# Dialogue: two engineers trace which settings an agent server uses on Microsoft Foundry

Priya runs self-hosted Claude Managed Agents on her team's server, which sends its model calls to Claude through Microsoft Foundry. Tomás is new to the project and wants to understand the retention setup.

**Tomás:** The calls come from our own server. Does legacy zero data retention, Legacy ZDR, treat them differently from other Foundry calls?

**Priya:** No. It covers the server's model calls the same way it covers other Foundry calls, provided it's enabled for the Azure subscription that holds our Foundry resource.

**Tomás:** Why the subscription?

**Priya:** Anthropic configures what it retains from Foundry calls for each Azure subscription. Legacy ZDR is enabled at that level, and so is the HIPAA configuration, which organizations with protected health information use.

**Tomás:** We have a Claude Console organization as well. I expected its retention settings to follow us.

**Priya:** They don't apply to Foundry calls, and that includes any kind of ZDR.

**Tomás:** Suppose another department's subscription has ZDR. Would our resource inherit it?

**Priya:** It doesn't carry over between subscriptions. Anthropic would have to enable Legacy ZDR for ours.

**Tomás:** And until that happens?

**Priya:** It's off, which is the default on Foundry. Eligible customers can request it whether they use Hosted on Azure or Hosted on Anthropic, and Anthropic decides whether to approve.